Priya runs a three-person agency that has just won a contract to add video meetings to a client's tutoring platform. She already uses Claude and wants packaged Zoom development guidance she can hand to her team.

The Zoom Plugin fits that need. It lives in the `partner-built/zoom-plugin` directory of the anthropics/knowledge-work-plugins repository on GitHub. It is a Zoom developer plugin centered on two things: workflows written as `SKILL.md` files, and reference material. Each workflow is a skill with its own folder, such as `skills/start/SKILL.md`. According to its README, the plugin helps plan, build and debug Zoom integrations and routes into the right Zoom references without making the user read the whole doc tree first. Priya can install that directory as a local Claude plugin, whose manifest is `.claude-plugin/plugin.json`.